**`permission_policy` on a custom tool definition**

`permission_policy` controls which calls to a custom tool can run in Claude Managed Agents (beta). You add it directly to the custom tool definition, beside `name`, `description`, and `input_schema`. Your application must act on each call's outcome before you set it. This Python SDK example applies `auto`, under which the server allows, denies, or asks about each call:

```python
agent = client.beta.agents.create(
    name="Support Agent",
    model="claude-opus-5-6",
    tools=[
        {
            "type": "custom",
            "name": "add_ticket_note",
            "description": "Add an internal note to one support ticket and return the note ID.",
            "input_schema": {
                "type": "object",
                "properties": {
                    "ticket_id": {"type": "string", "description": "The ticket ID"},
                    "note": {"type": "string", "description": "The text of the note"},
                },
                "required": ["ticket_id", "note"],
            },
            "permission_policy": {"type": "auto"},
        },
    ],
)
```